**Q: How much setup do the common Claude Code workflows need?**

Very little. Of the ten common Claude Code developer use cases in the Claude Help Center guide, only issue-tracker integration requires configuration. That one needs a one-time MCP (Model Context Protocol) connector setup, done in `.mcp.json`, so that Claude Code can query your tracker and read tickets. Tasks such as fixing a failing test, explaining unfamiliar code, triaging a stack trace, or writing tests need no configuration. Two others have small prerequisites: refactoring with a plan requires pressing Shift+Tab until the mode indicator shows "plan," and reviewing a pull request requires an authenticated GitHub CLI, which you set up by running this once:

```
gh auth login
```